**Q: I chat with Claude Desktop in Hebrew, and the replies get scrambled whenever English words show up in the middle. Is there a plugin for that?**

Yes. Rtl Chat Fixer, a plugin listed in the Claude marketplace, addresses this problem. RTL stands for right-to-left, the direction in which Hebrew is written. According to its listing, the plugin fixes jumbled RTL text in Cowork and Claude Desktop chat. It does so by teaching Claude how to structure mixed-direction responses, meaning replies that contain text running in both directions, such as Hebrew with English words inside it. Hebrew is one of four languages that the listing names, alongside Arabic, Persian and Urdu, and the listing says the plugin covers other RTL languages too.